**We push our Claude Code plugin policy through MDM to every laptop. I assumed cloud sessions would inherit it, but the plugins aren't there. What's wrong?**

The assumption is the problem. MDM policies and managed settings files (`managed-settings.json`) stay on the user's machine, so a Claude Code cloud session in an Anthropic-hosted environment never sees them. Server-managed settings are the only managed source that reaches such a session, and the session waits for them before it installs plugins.

To cover those sessions, set `extraKnownMarketplaces` and `enabledPlugins` as JSON at **Organization settings > Claude Code > Managed settings** on claude.ai, which requires an Owner role in your Claude organization. Keep the keys in your MDM policy as well, since a session can run without server-managed settings. This answer covers Anthropic-hosted environments only, not self-hosted ones.